**A Claude gift that arrives in the inbox**

A recipient who found a message in their inbox with a personal note from the giver and a redemption button had been sent a Claude plan directly. That experience came from the email delivery option for Claude gift subscriptions. It applied to gifts bought during the time purchasing was open; buying a Claude gift is not possible at the moment.